**Q: I'm new to the Compliance API. When someone clicks "Send to" and asks Claude to copy an artifact into another app, how do I tell which artifact and which app?**

Look at the `claude_artifact_partner_send_requested` activity in `GET /v1/compliance/activities`. Two string fields on it are always present. The artifact is given by `claude_artifact_id`. The app is given by `partner_mcp_directory_server_id`, the tagged ID of the partner's MCP directory listing, which is the listing's public ID.

Be careful about how much weight you put on the partner ID. The value is whatever the member's Claude app reported, and it is not independently verified. That same app reports the requests themselves, some of which may go unrecorded.